`test_message_delta_fields_are_all_accumulated`, `test_tracks_tool_input_type_alias_is_up_to_date` and `test_binary_media_types_track_generated_api_types` are the existing tripwire tests listed in the `CLAUDE.md` file of the anthropic-sdk-python repository. The first two each come in a stable and a beta version. A tripwire test compares a hand-written list with the generated type it was derived from, and it fails when a spec change alters one and not the other.